The Zoom RTMS reconnection window is 60 seconds for the signaling connection and 65 seconds for the media connection. Signaling is the control-plane WebSocket, and media is the data-plane WebSocket that delivers audio, video and other streams. These windows appear in the RTMS connection architecture guide of the partner-built Zoom plugin in anthropics/knowledge-work-plugins, which also states that RTMS does not auto-reconnect and that the developer must implement reconnection.